Between writing an agent loop by hand on the Messages API and letting Anthropic host everything through Claude Managed Agents, there is a middle option for building with Claude. The developer still operates the process, but the agent loop, which is the cycle that drives the agent's work, and tool execution come already provided. That middle option is the Claude Agent SDK.